To see many MCP tasks at once, each with its identifier, current state and retention time, a requestor under SEP-1686 (created 2025-10-20, covering the experimental tasks feature of the `2025-11-25` Model Context Protocol specification) reads one page of entries at a time. An entry always has `taskId`, `status` and `keepAlive` (milliseconds, or `null` for unlimited). It may add `pollFrequency`, a suggested polling interval in milliseconds, and `error`, a message used when the status is `failed`. A `nextCursor` string points to the following page and is absent on the last one. These fields, with the entries held in a `tasks` array, form the `tasks/list` response.